The token issues troubleshooting page, `token-issues.md`, belongs to the OAuth skill of the partner-built Zoom plugin for Claude, which is kept in Anthropic's knowledge-work-plugins repository on GitHub. It is a short page stored at `partner-built/zoom-plugin/skills/oauth/troubleshooting/token-issues.md`. It lists the common Zoom OAuth error codes as the range 4700-4741. For details on any specific error, the page refers readers to `../references/oauth-errors.md`, the file in the OAuth skill's `references` folder that it names as the complete error reference.